During a night deployment, site reliability engineer Hana rolls out a new `gateway.yaml` for the Claude apps gateway. It worked in staging, but the production container exits immediately and logs this line:

```
Unrecognized key(s) in object: 'input_tagging'
```

The production server is running an older release than staging. The `input_tagging` key sits inside a Bedrock upstream's `guardrail` block and makes the gateway add the input tags that an Amazon Bedrock guardrail's prompt attacks filter needs. It requires Claude Code v2.1.316 or later on the gateway server, and a gateway on a version that lacks the key exits at startup with that message.

Hana can upgrade Claude Code on the gateway server to v2.1.316 or later, or remove `input_tagging` until she does. The `guardrail` block alone needs only v2.1.281, which explains why production accepted it before the new key arrived.